**Can a workflow run in Claude Managed Agents reuse agents that already exist, or does it only ever make up its own? If it can, how many?**

It can reuse them, up to 20. In Claude Managed Agents (beta), list the existing agents under the `workflows` member of the `multiagent_20261001` block:

```text
workflows: {"type": "enabled", "predefined_agents": [...]}
```

Entries take the same forms as those in `subagents.predefined_agents`, the roster of agents used for direct delegation. The two lists are separate, though: a workflow run (the background execution of a multi-agent program your agent writes) ignores the roster, so an agent needed in both roles goes in both lists. By default the workflow can still define agents of its own alongside the listed ones. Amazon Bedrock doesn't accept this `multiagent` type.